For companies offering Enterprise Frontier Safeguards (EFS) on Claude Platform on AWS or Claude Models on Google Cloud (Anthropic managed), the eligibility list arrives by one of two routes. The first is an API download, made from a Claude Platform organization that is approved to offer EFS and has accepted the EFS terms. Both conditions apply to that organization. The second route is the company's Anthropic account team, which can send the list as a file. Eligibility list calls are among the onboarding calls used to bring a customer on.